Helen chairs a weekly design review and only sometimes wants it transcribed. She asks the team's developer whether she can turn the transcription feed on herself during a call, and whether that means extra code on his side.

She can, and the handling stays the same. The Zoom plugin, a partner-built Claude plugin, explains in its RTMS bot example that RTMS (Real-Time Media Streams) can be started manually inside a meeting. The host clicks **Apps**, then the team's RTMS app, then **Start RTMS**.

The other route is programmatic, a `POST` to `https://api.zoom.us/v2/meetings/{meetingId}/rtms`. Both routes trigger the same webhook, `meeting.rtms_started`. A bot that listens for that one event therefore connects whether Helen clicked the button or a backend service made the API call.